**Revising a brief until its citations pass**

To get a research brief whose links and quotes have been checked, pair the writing agent with a stateless grader. The grader fetches each URL, tests each quote against a rubric, and its feedback prompts another revision until the draft passes. Claude Managed Agents provides this grade-and-revise loop as Outcomes, with `user.define_outcome` and the `span.outcome_evaluation_*` events. A May 2026 Claude Cookbook recipe, "Outcomes: agents that verify their own work", builds it.